**Who decides whether an action runs? Four checkpoints in Claude Code**

Claude Code evaluates a requested action through several separate mechanisms. Each of the four below changed between June 22 and June 25, 2026.

**The auto-mode classifier.** In auto mode, shell commands matching arbitrary-code-execution patterns go through a classifier. The `autoMode.classifyAllShell` setting, added in 2.1.193 (June 25, 2026), widens that scope to all Bash and PowerShell commands. Denials became easier to understand in the same release, which put the reason in the transcript, in the denial toast and under recent denials in `/permissions`.

**The sandbox's network dialog.** A sandboxed connection to a host can raise a permission dialog. Answering "Yes" once led to another prompt on every connection. Version 2.1.191 (June 24, 2026) made Claude Code remember an allowed host for the rest of the session.

**The sandbox's credential block.** This checkpoint is a setting. `sandbox.credentials`, added in 2.1.187 (June 23, 2026), blocks sandboxed commands from reading credential files and secret environment variables.

**Prompts from background subagents.** When a subagent working in the background needed permission, the earlier behavior was to deny it automatically. Version 2.1.186 (June 22, 2026) routed those prompts to the main session instead. The dialog identifies the agent that is asking, and Esc denies only the tool in question.

To pick the right control, match it to the concern: classifier coverage of shell commands belongs to `autoMode.classifyAllShell`, and access to secrets from sandboxed commands belongs to `sandbox.credentials`. The two dialogs are answered during the session.